A hobbyist named Oluwaseun is writing a mod, an extension for Claude Code, in his spare time. It needs a helper program that stays running rather than exiting straight away. He also wants the mod to know when someone has scrolled up to reread earlier parts of the conversation in fullscreen.

Claude Code 2.1.336 added two things for mods that match these needs. `$.process.open` holds a long-lived child process, which suits his helper program. `view.isScrolledBack` tells when the fullscreen transcript is scrolled away from the bottom, which answers his second question. Oluwaseun uses `$.process.open` to keep the helper running and checks `view.isScrolledBack` to learn whether the reader has moved away from the latest part of the transcript.